The scenario analysis table under DCF Analysis in the initiating-coverage skill's report template presents the discounted cash flow valuation for three cases. Its rows are the Bear Case, the Base Case and the Bull Case. Its columns give enterprise value, equity value and price per share for each. The template belongs to the equity-research plugin in Anthropic's anthropics/financial-services repository on GitHub.